`/branch` is the Claude Code CLI command that branches a session from the inside: it copies the conversation so far, moves you into the copy, and leaves the original intact. It accepts an optional name for the new branch:

```text
/branch try-streaming-approach
```

The name can be left off. In that case Claude Code names the new branch after the first prompt in the conversation.